**I was poking around the chief_of_staff_agent example in Anthropic's claude-cookbooks repo and saw a command called `slash-command-test`. Am I right that it flips the order of the words you give it, not the letters?**

Yes, it works on words. The body of the `slash-command-test` command, in the `chief_of_staff_agent` example under `claude_agent_sdk`, is a single line of prompt text below the frontmatter:

```markdown
Reverse the following sentence word wise: $ARGUMENTS
```

`$ARGUMENTS` is a placeholder, and the sentence to be reversed takes its place. The phrase "word wise" tells Claude to reverse the order of the words in that sentence. If "agents read files" stands in for `$ARGUMENTS`, the prompt is asking for "files read agents". The command's body contains that one instruction and nothing else.